**Q: If I turn off third-party analytics in our Claude organization settings, does Claude for M365 go completely silent?**

No. With a Claude account sign-in, the add-in stops sending error reports and most usage events, but only once it has loaded the organization's settings. Earlier events, such as those during sign-in, can still be sent.

The setting does not stop:

- a small set of usage events with no conversation content, file contents, or file names
- session records sent to Sentry before the settings load
- feature-flag requests, and feature variants sent directly to Anthropic
- the identifiers on model requests
- traces, logs, and metrics sent to Anthropic, other than crash log records

It also does not apply to members managed from the Enterprise Admin Console.